**Updating alerts for refused repository settings**

Operators of the Claude Code self-hosted runner who alert on refused repository settings had a task after December 21, 2026. In version 2.1.354 the error message was reworded to identify both the file and the specific entry, so a pattern written for the earlier message is out of date. The string to match from that release on is `[runner:session] repo-committed`.